Waiting for AI models to improve, while knowing where they currently fall short, carries significantly less overhead than engineering around their weaknesses, though a company's risk tolerance may rule it out. The view rests on a pattern often observed among companies: significant infrastructure gets built for model shortfalls and then becomes moot when models get better. Both the observation and the caveat come from Anthropic's data team, in "How Anthropic enables self-service data analytics with Claude," dated June 3, 2026.